**Quick one: what is Claude Code, in a sentence?**

Anthropic's "Claude Code: Foundations" webinar describes it as "the agentic coding tool that lives in your terminal and your repo." Two places are named there: the terminal, where you run it as a command-line tool, and the repository, which holds the code it works on. The word "agentic" refers to the way it works through a task in a loop of reading, planning, acting and observing. The webinar demonstrates that loop on a live bug in a real repo.